**Plugin management and the Sessions dialog in Claude Code for VS Code**

Native plugin management came to Claude Code in VS Code with version 2.1.16 on January 22, 2026. The Sessions dialog gained a capability in that same version: OAuth users could browse and resume remote Claude sessions from it. Two plugin features had reached VS Code earlier, in version 2.1.10 (January 17, 2026), which added an install count display to plugin listings and a trust warning when installing plugins.